To avoid registering on every launch, Samuel's MCP (Model Context Protocol) client saves each OAuth client ID it receives. He files the saved entries under the MCP server's address, with no record of who handed them out.

That storage scheme breaks a requirement of the MCP specification, version `2026-07-28`, called authorization server binding. Clients that use pre-registered credentials, or that persist credentials obtained through Dynamic Client Registration, MUST associate them with the specific authorization server that issued them. The key for that association is the authorization server's `issuer` identifier.

Samuel restructures his store so that each entry is looked up by `issuer`. The rule covers both the static credentials his users enter and the ones obtained automatically through Dynamic Client Registration, which is deprecated as of `2026-07-28`. Client ID Metadata Documents, where the client ID is a self-hosted HTTPS URL, are portable across authorization servers.